**How a team changed once agentic coding became the default**

What happens to an engineering team's processes and structure after agentic coding (writing code with AI agents) becomes its default way of working? An account of those changes was given at the event Code w/ Claude SF 2026 by the Director of Engineering for Claude Code and Claude Cowork, Fiona Fung, who described that team's experience. The written coverage appeared on June 3, 2026, under the title "Running an AI-native engineering org".